Your organization has published a plugin and you want Claude to load it in Slack through a Bundle. The beta Claude Tag API, open to Claude Enterprise organizations, accepts it only if it meets the conditions for adding plugins, and it identifies the plugin by a value prefixed `plugin_`. That value is the `id` field you get back from listing plugins in the Plugins API with `owner_type=organization` as the filter.